Roughly 50–150k tokens covers a quiet week of Claude on call, since such a week amounts to about one weekly handoff. Each alert triage is estimated at around 30–100k, possibly several times more for a page-severity incident with parallel fan-out. If the optional weather report is on, a full cycle takes about 2–5k and an early exit about 0.3k. These estimates vary with the model and the stack, are meant only as orders of magnitude, and should be checked by measuring spend during a pilot. They are the budgeting anchors in Anthropic's oncall-kit `routines.md` template.